A plant controller notices that most data problems still leave her with a number and a caveat, yet two of her totals did not appear at all. She wants to know why those were withheld.

The claude-for-manufacturing plugin (anthropics/claude-plugins-official) lists, in its consolidated dataset contract, how a skill reading the joined workbook reacts to bad or missing data. Most situations degrade, meaning the skill carries on with a stated limit. Two block totals instead.

The first is a row whose `join_status` is `duplicate`. It blocks any total that includes that key, and both rows are surfaced. On `production_output`, for instance, two rows for the same work order, shift and production day are a duplicate key, while the same work order on another shift is not.

The second is `mixed_sign` in `integrity_flags`, which blocks any total of that record type's quantities.